An axis label too long to fit should be shortened or wrapped, and a 90-degree rotation avoided whenever possible, so it stays readable. For precision, data labels are reserved for key points rather than attached to each bar, and particular points can be highlighted with text annotations. Anthropic's Data Analyst plugin sets out these rules under typography in its data-visualization skill, stored in anthropics/knowledge-work-plugins.